**Q: New to this. Where does the connect token go for a Claude Enterprise MCP tunnel on Docker Compose, and how do I start the thing?**

Store it in `data/connect-token`, with mode 0400 and owned by UID and GID 65532. From the deployment directory, run this in bash or zsh and paste the token at the prompt, which reads it silently:

```bash
(
  sudo -v && printf 'Connect token: ' && read -rs TOKEN; echo
  [ -n "$TOKEN" ] && printf %s "$TOKEN" |
    sudo install -m 0400 -o 65532 -g 65532 /dev/stdin data/connect-token &&
    sudo ls -l data/connect-token
)
```

The listing should show the current time and a size above zero. When it does, start the tunnel stack from the same directory:

```bash
docker compose up -d
```